**An error that lists the valid template IDs**

If an action in the Claude Agent SDK's email-agent demo (anthropics/claude-agent-sdk-demos) refers to a template ID that matches nothing, the error shows which IDs would have been valid. Templates are the reusable definitions behind the demo's clickable chat actions. The TypeScript code in the Actions Specification (v2) joins `availableIds` into the message after the words "Available templates:" and sets `success` to false:

```typescript
return {
  success: false,
  message: `Template "${templateId}" not found. Available templates: ${availableIds.join(", ")}`
};
```

This return sits inside an `if (!template)` block, the invalid template error case.